The preclinical study analysis workflow in Claude, which compares studies and builds reports from experimental records, has one prerequisite: Claude must be connected to the user's research data management system. Benchling is one example of such a system, and other platforms can fill the same role. The connection supplies the context that Claude draws on when it retrieves study data and compiles it across experiments.